**Q: I fixed a bug in `lib/streaming/_messages.py` in anthropic-sdk-python. Are there other places where the fix has to land before I open the PR?**

Check the code's twins. The repository's CLAUDE.md says that a fix to one twin goes to the other, so a change to the sync version also goes to the async version, and the reverse.

The same holds for stable and beta code. `lib/streaming/_messages.py` is paired with `_beta_messages.py`, and `resources/messages/` is paired with `resources/beta/messages/`.

A related rule covers `create`, which has siblings. Behaviour added to `create`, such as the `DEPRECATED_MODELS` warning, also goes on `stream`, `parse` and `tool_runner`.